The Microsoft 365 audit log of an organization records all Graph API calls made by Claude's Microsoft 365 connector. It can be accessed through the M365 Compliance Center. Each entry shows the timestamp, the user, the operation performed and the resource accessed, and retention periods match the organization's Microsoft 365 audit policy. In addition, Anthropic logs authentication and tool execution events.